A customer's draft calls both companies "joint controllers," permits processing for the service "and related purposes," and says little about downstream vendors. The lawyer at the hosting company that received it wants to know what to look at in these opening clauses.

The dpa-review skill in Anthropic's claude-for-legal privacy-legal plugin covers all three among the core terms it checks in every Data Processing Agreement. On roles, it looks for a clear controller/processor designation that matches reality, and it names a mismatched label such as "joint controller" as a common fight. On processing scope, it looks for processing limited to documented instructions and defined purposes, and it watches for open-ended expanders like "and related purposes." On subprocessors, it wants the current list disclosed and a change mechanism defined. The usual dispute there is blanket approval versus veto versus notice-only, and the team's playbook supplies the position.